**Q: If Remote Control drops over a login problem, do I lose my Claude Code session? And where do I see why it dropped?**

Your local Claude Code session survives and continues without Remote Control. When Claude Code can't refresh your login and stops Remote Control, it reports the reason in two places: a warning, and a transcript line that begins with `Remote Control disconnected`. The cause sits in the middle part of that line, for example:

```text
Remote Control disconnected — Claude.ai login was rejected — run /login, then /remote-control
```

Here `Claude.ai login was rejected` is the cause, and the final part tells you which commands to run.